An attorney with an open investigation log may want to know what witnesses said, where their accounts conflict, which gaps remain, or which evidence is strongest on each issue. Anthropic's claude-for-legal repository on GitHub includes a skill built to answer those questions from the log itself. It belongs to the Employment Counsel Plugin, whose directory is `employment-legal`, and it is named `investigation-query`.